Halfway through a setup checklist for a furniture retailer's product-description generator, two steps remain: register the company's external key with its Claude Console organization, then point one workspace at it. The engineer wonders which credential each step takes.

The answer is the same for both. The Admin API counts them as sensitive actions because they change how data is protected, so by default each needs an access token with the `org:admin` scope.

Creating an external key uses `POST /v1/organizations/external_keys`, and changing an existing one uses `POST /v1/organizations/external_keys/{external_key_id}`. Setting a workspace's key happens on the workspace requests, with the `external_key_id` field: `POST /v1/organizations/workspaces` or `POST /v1/organizations/workspaces/{workspace_id}`.

No type of API key can send these by default. The engineer runs both steps with the short-lived token, whose brief lifetime limits the harm of a leak.